A product manager at an online design school wants two extras in the live critique rooms: a way to capture a still picture of the session, and a way to notice when someone begins sharing a screen. The team's developer built the rooms with the UI Toolkit for the Zoom Video SDK and wonders how much to take over by hand.

The session lifecycle reference in the partner-built Zoom plugin, in Anthropic's knowledge-work-plugins repository, advises those using UI Toolkit to let it manage most lifecycle and rendering. Lifecycle here means the session's course from joining through streaming and rendering to leaving.

Custom needs call for a check first. Snapshot and screen-share detection are the reference's own examples. For each one, the developer should confirm whether the Toolkit exposes it or whether the underlying SDK APIs must be used. The reference does not say which applies to either feature.